**Q: A colleague told me the marketplace archive validation call fails unless I send a beta header. Is that true?**

It isn't. On the Claude Plugins API's Validate Plugin Marketplace Archive endpoint, available to Claude Enterprise organizations only, `anthropic-beta: ce-plugins-2026-09-01` is optional: the endpoint accepts it but doesn't demand it. The condition is that a request omitting the beta header has to include `anthropic-version`. This call has no beta header and is valid:

```bash
curl https://api.anthropic.com/v1/organizations/plugin_marketplaces/validate_archive \
    -H 'Content-Type: multipart/form-data' \
    -H 'anthropic-version: 2026-10-21' \
    -H "Authorization: Bearer $ANTHROPIC_API_KEY" \
    -F 'archive=@/path/to/archive'
```

What you can't do is leave out both headers.